A dance-studio scheduling assistant runs in two places: one deployment uses Claude Platform directly and the other uses Claude Platform on AWS. The developer wrote a single client with one secret-key setting to fetch the records of Anthropic staff viewing data, and that design fits only one of the deployments.

Those records are Access Transparency's `anthropic_access` events in the Compliance API Activity Feed, and authentication for reading them depends on the platform.

For the direct deployment, he sets up the Compliance API and creates a Compliance Access Key or an Admin API key that can read the Activity Feed.

For Claude Platform on AWS, no Compliance API key is used. He signs each request with his AWS credentials, and his IAM principal needs the `aws-external-anthropic:ListComplianceActivities` action. The Compliance API must be on in both cases.